For a board presentation, a finance manager asks a developer to show Claude activity "since last autumn", meaning October 2025, with dates written the way her spreadsheet shows them, such as 10/01/2025.

The developer plans to use the Get Activity Summaries endpoint (`GET /v1/organizations/analytics/summaries`) in the Claude API's beta organization analytics, which serves Claude Enterprise organizations and needs a key with the `read:analytics` scope. Her request runs into the rules for `starting_date`. This required query parameter is a UTC date in YYYY-MM-DD format, and it can be no earlier than 2026-01-01. The earliest series he can request therefore begins like this:

```bash
curl -G https://api.anthropic.com/v1/organizations/analytics/summaries \
    -H "Authorization: Bearer $ANTHROPIC_API_KEY" \
    -d 'starting_date=2026-01-01'
```

The start is inclusive, so January 1, 2026 is part of the requested range.